**Q: New to this. What exactly is the "OAuth app" in Linked billing, and where do I make one?**

Think of it as your product's registration with Anthropic. Linked billing, in beta on the Claude API, needs it before customers can link their own Claude organization and pay for usage in your product.

To make one, open the OAuth apps page in the Claude Console (`https://platform.claude.com/customers/oauth-apps`) and click **Create**. The app connects two values: a client ID and a redirect URI. The redirect URI is the address inside your product where a customer's browser lands once they have approved. You enter it along with the app's name, and it has to satisfy the redirect URI rules.